**Uploading survey results and interview notes to Claude**

*New here. My NPS responses are in a CSV and my interview transcripts are PDFs. They aren't in any tool I've connected. How do I get them in?*

Upload them straight into the chat, in either of two ways. Click the (+) button in the chat bar to browse your files, or drag and drop the files into the chat box area. This is the route for any feedback that sits outside your connected tools: NPS survey responses as CSV, interview transcripts as PDF, feedback forms and user research notes. Claude then reads these uploads together with the data it pulls through connectors, the links to tools such as Intercom that you enable in Settings > Connectors.